**Will the `/market-trends` command in the research-agent demo look at how customers are changing, and at new rules affecting an industry?**

Both topics are in its prompt. The `/market-trends` slash command, part of the research-agent demo in Anthropic's anthropics/claude-agent-sdk-demos repository, follows a seven-part Trend Analysis Framework, and two of those parts match your question. Part four, Consumer/Business Behavior, asks about shifting preferences, new use cases and changing expectations. Part five, Regulatory and Policy, asks about new regulations, policy changes and compliance requirements. They appear in `research-agent/.claude/commands/market-trends.md` like this:

```markdown
### 4. Consumer/Business Behavior
- Shifting preferences
- New use cases
- Changing expectations

### 5. Regulatory and Policy
- New regulations
- Policy changes
- Compliance requirements
```